Async tools on the Claude API are used through `/v1/messages` with the wait tool or with `status: "running"` tool results. They are eligible for zero data retention (Legacy ZDR and the beta Enterprise Frontier Safeguards ZDR) but not for HIPAA readiness. Without a message thread, async tools add no storage of their own. On a message thread (a request with `thread`), which isn't ZDR eligible, the thread's own retention applies to the whole conversation, including running calls.